**Briefing: Document Checking in Middle-Office Operations**

*Where does document checking fit in Anthropic's guide "The AI Investment Firm"?*

It is one of four main use cases the guide names for middle-office operations, under the title "Checking reports, notices, and confirms against the firm's records". The other three are reconciling positions and investigating breaks (items that do not match), handing shared-inbox triage to an agent, and briefing the team before market open.

*Is this where a firm normally begins?*

No. Anthropic's guide says reconciliation is the usual place to start with agents in operations.

*What does Claude do with statements?*

In the guide's description, Claude takes statements from brokers and administrators and compares them against the firm's internal numbers. When the figures differ, it cites each discrepancy by page.

*What about documents other than statements?*

The guide names three further types: notices, confirms (trade confirmations) and portfolio-company reporting packs. Claude handles these in two stages. It first converts them into structured terms, and then it checks them against the firm's records.

*Who sees the results?*

Mismatches found in notices, confirms and reporting packs are flagged for the operations team.

*How do the two halves of the use case differ?*

Broker and administrator statements are compared with internal numbers and yield page-cited discrepancies. Notices, confirms and reporting packs are first turned into structured terms, and the check yields flagged mismatches.